**Is there somewhere on Claude Platform to begin putting together and testing a ticket routing workflow?**

Yes, the Claude Console, at https://platform.claude.com/dashboard. You can start building your Claude ticket routing workflow there and start evaluating it too. A proper evaluation needs clear thresholds that define a good result, for example 95 percent accuracy out of 100 tests, or a 50 percent average reduction in cost per classification (across 100 tests) compared with your current routing method. For additional example code and detailed evaluation guidance to use alongside the Console, see Anthropic's classification recipe at https://platform.claude.com/cookbook/capabilities-classification-guide.